A physician-inventor has built a device that works unlike anything she can find among cleared products. She wonders what evidence regulators asked of other first-of-a-kind devices.

For novel devices, the clinical-trial-protocol skill in Anthropic's anthropics/healthcare repository has the De Novo Research Track, Step 2A.3c of its research reference. The skill says to consider this track when a Class II device turns up no predicates. Claude is told to query the FDA De Novo Database by device type or by similar mechanism.

From relevant De Novo grants, Claude extracts the DEN number and device name, the classification decision (Class I or II), and the special controls imposed if the device was placed in Class II. It also records the clinical evidence required, namely study designs and sample sizes, and the rationale for why a low-moderate risk determination was made.